**Does an agent update reach sessions already in progress?**

*So we're about to switch our agent's tools from `always_allow` to `auto`, and there are a dozen sessions open. Do they flip over right away, or what?*

They don't. In Claude Managed Agents (beta), a running session keeps the toolset configuration it was created with, and permission policies are part of that configuration. Once you update the agent, sessions created afterward use `auto`, the policy under which the server allows, denies or asks about each call. Your dozen open sessions stay on `always_allow` and keep running calls without a check. To change the policies of one of those existing sessions, update that session's tools.